**policy-monitor and explicit changes of position**

The `policy-monitor` skill (`ai-governance-legal` plugin, anthropics/claude-for-legal) distinguishes between extending an AI policy position and genuinely changing it. In the second case, Claude is instructed to have the draft say so explicitly. The skill supplies model wording with a placeholder for the area concerned: "This update reflects that we now use AI in [new category] — the previous language did not cover this." The instruction is one of the skill's standards for suggested policy language.